A sales deck at a translation agency promises clients the same Anthropic safeguards that staff linguists hope to get on their internal glossary tool. The developer, asked to enable it by the end of the sprint for both groups, needs to know whether that promise holds.

Two conditions govern Enterprise Frontier Safeguards (EFS), the beta program the deck refers to. First, turning it on is possible only for companies that Anthropic approves, so a developer can't enable it before approval. On Claude Platform, approval starts with an application in the Verification Portal, Anthropic's site for applying to programs.

Second, EFS is for the organization's internal use only. The glossary tool fits that limit. Offering EFS to the agency's clients is allowed only if Anthropic approves the company to offer EFS to its customers, so that slide should wait for such an approval.